**Worked Example: Researching Three Coins with the CoinGecko Connector**

Suppose a user has added the CoinGecko connector to Claude from the Claude marketplace on claude.com. The connector brings in live crypto market data powered by CoinGecko, covering prices, charts, trends and sector rankings. The user is interested in three coins and wants to see how they stand against each other. Here is one order in which the questions could be asked.

**Step 1: Establish where each coin stands now.** The user asks for current figures on all three. The connector's listing says it offers real-time prices, market cap, trading volume and rank, and puts its coverage at 20,000+ coins.

**Step 2: Put them next to each other.** The user requests a side-by-side comparison. Three coins fit, since the connector compares between two and four. The comparison covers four measures: price, market cap, FDV and performance. Had the user started with five coins, the set would fall outside the stated 2–4 range and would need to be trimmed or split.

**Step 3: Look at the projects.** To go beyond market figures, the user asks for project fundamentals, which the connector can pull.

**Step 4: Read the news.** The user asks for news about one of the three coins, then for crypto news in general. Both requests are supported, as the connector retrieves news for a single coin or globally.